A host application that wants to receive a completed turn from the back-office merchant agent, and prefers to build on the Claude Agent SDK's loop, has a dedicated runtime in the anthropics/commerce-agents repository. In that runtime, looping, caching and the loading of skills are left to the SDK. The prompt, skills, tool contracts and executor match those of the Messages API runtime (`runtime-messages-api`), and a console that approves changes is added on top. This runtime is the package `merchant_agent_sdk`, found under `merchant-agent/runtime-agent-sdk`.